**Q: I've parsed the `data:` lines from a streaming Claude API call over raw HTTP. Which field actually holds the words?**

The words are in `delta.text` of `content_block_delta` events. In the raw Server-Sent Events (SSE) stream, each such event has a `delta` object, and for text its type is `text_delta` with the new piece in a `text` field:

```
event: content_block_delta
data: {"type":"content_block_delta","index":0,"delta":{"type":"text_delta","text":"Hello"}}
```

This event adds `Hello` to the content block at index 0. Since each delta is incremental, append the pieces in order to build the reply. Check `delta.type` before reading `delta.text`, because `content_block_delta` also carries other delta types, such as `thinking_delta`, whose content is in a `thinking` field.